The `filter[]` parameter of `GET /v1/organizations/analytics/skills`, the Claude API's beta Get Skill Usage endpoint, supports five dimensions: `product`, `rbac_group_id`, `share_status`, `skill_name` and `user_id`. A dimension is the part before the colon in a `dimension:value` entry, such as `share_status` in `filter[]=share_status:private`. An unsupported dimension returns 400. The endpoint is for organizations on a Claude Enterprise plan and requires the `read:analytics` scope.